Finding a particular record in QuickBooks Online or Xero from Claude depends on what the ledger can filter: any field that the ledger will filter on can be used as a search criterion. Searchable records span invoices, bills, journal entries, purchases and deposits, along with customers, vendors, items and accounts. This search capability is described in the Claude marketplace listing for NumbersGame MCP.